**Review notes on a draft checklist for moving memory in and out of Claude**

A teammate drafted this checklist for people who use the Claude apps on the web or Claude Desktop:

```
1. Run the recommended export prompt in the old AI service. Do not edit it.
2. No copy of the old service's output is possible except the pasted text.
3. In Claude, look under Settings > Capabilities to import.
4. Backing up Claude memory requires the .zip download.
```

**Line 1 is too strict.** The recommended export prompt, which asks the old service to list all that it has stored about you, can be customized. Editing it is how a person excludes sensitive information before anything is imported into Claude.

**Line 2 misses an option.** When the current AI service supports generating files, it can be asked to export the memory as a Markdown file, which gives the person a copy for their records.

**Line 3 points to the legacy location.** Seeing Memory in Settings > Capabilities is a sign of the legacy memory experience, which only a small number of users still have. In the new experience, the import begins at Settings > Your Claude (Settings > Memory in the older Settings layout) with "Import," which opens the prompt and a text box for pasting.

**Line 4 overlooks the chat method.** Memory is also reachable in a conversation by asking Claude, "Write out your memories of me verbatim, exactly as they appear in your memory." Pasting the answer into a local file produces a backup, or text to carry to another AI service.

**One addition.** The checklist should warn that memory imports are experimental and that Claude may not always incorporate imported memories.